Listing, interrupting, or archiving one agent's thread in a multiagent session is a beta capability whichever model the session uses. You can do it from Amazon Bedrock, Claude Platform on AWS, Claude Models on Google Cloud (Anthropic managed), or the Claude API. Nothing has to be switched on, because the Managed Agents API keeps the capability always on, but the required header `managed-agents-2026-04-01` must be sent. Claude Managed Agents calls these per-agent threads session threads.